**Q: The TTL ran out, my MCP client tried to refresh the prompt list, and the server is down. Do I have to throw the old copy away?**

No. The Model Context Protocol proposal SEP-2549 (created 2026-04-09, status Final) says clients MAY serve stale responses when errors occur while re-fetching, for example because of network issues or server downtime. A response is stale once its `ttlMs`, the server's time-to-live in milliseconds, has elapsed since receipt.

The TTL is a hint about how long the client can safely rely on the data, and real-world conditions may require flexibility. Using the old `prompts/list` result after a failed refresh is permitted but not required. SEP-2549 is a historical record, so the current MCP specification has the final word.